Halfway through a tutorial, a developer of a homework-grading tool gets stuck. She is building on Amazon Bedrock, the walkthrough tells her to upload student essays through a Files API, and she can find no such thing on her platform.

The walkthrough was written for another platform. The general Claude Managed Agents guides describe the Claude API, and Claude Managed Agents on Amazon Bedrock (in beta) departs from them in several places. Bedrock has no Files API: a new session names files and folders in the sandbox or, with Amazon Bedrock AgentCore Runtime, in Amazon S3 buckets. It also has no environments API and no Skills API.

Before following any general guide, she should read the list of Amazon Bedrock differences for that topic and adjust the steps to match.